Developers looking for the standards behind Claude's automatic connector sign-in have two to read. The Identity Assertion JWT Authorization Grant (ID-JAG) is the basis for the signed token that Claude sends to an authorization server, while the MCP enterprise managed authorization extension defines the overall flow. Claude's feature built on them is Enterprise Managed Auth, also called auto-connect, for organizations on Team and Enterprise plans.